**Attributes that Claude Code keeps off metrics**

To avoid unbounded cardinality, Claude Code's OpenTelemetry export never puts certain attributes on metrics, so look for them in events. To link a user prompt to the events that follow it, use the UUID in `prompt.id`, which holds until Claude Code clears or replaces it. To see which host workspace directories were selected in the desktop app, read the string array in `workspace.host_paths`. The same events-only rule covers `agent_id`, `parent_agent_id`, `workflow.run_id` and `workflow.name`.